A frontend developer at a security-training platform is asked to add a panel that shows each customer's program status. Her first draft assumes a flat list of names, and it does not match the data that the Claude API sends back.

In the example response of the Claude API's Get User Profile endpoint, `GET /v1/user_profiles/{user_profile_id}`, the user profile (the record of an entity that a platform serves) has a nested `programs` object:

```json
"programs": {
  "cyber": {
    "requirements": null,
    "status": "active",
    "tiers": {
      "a": { "status": "inactive" },
      "b": { "status": "inactive" },
      "c": { "status": "inactive" }
    }
  },
  "efs": null
}
```

The `cyber` entry holds `requirements`, `status` and `tiers`. Tiers `a`, `b` and `c` each have a `status` of their own, separate from the one on `cyber`. The `efs` entry is null in this example, so her panel should handle that value.